Local recording, cloud recording and raw recording are three separate kinds of recording in the Zoom Meeting SDK, as the Windows local recording guide of the partner-built Zoom plugin (anthropics/knowledge-work-plugins) lays them out. Local recording writes meeting video and audio to the local disk as MP4 files. Cloud recording is saved to Zoom's cloud storage. Raw recording gives direct access to raw frames and is covered in a different file, `raw-video-capture.md`.